Retries draw on whatever time is left. In the Anthropic Go SDK, an attempt that uses four minutes of a five-minute context deadline leaves at most one minute for the attempts after it, since retrying never resets a context's timeout. Giving every try a bound of its own takes the per-retry request option `option.WithRequestTimeout()`, which follows the params in the call to the Claude API's Messages endpoint:

```go
params := anthropic.MessageNewParams{
	Model:     anthropic.ModelClaudeOpus5_6,
	MaxTokens: 1024,
	Messages: []anthropic.MessageParam{
		anthropic.NewUserMessage(anthropic.NewTextBlock("Name three prime numbers.")),
	},
}

ctx, cancel := context.WithTimeout(context.Background(), 5*time.Minute) // all attempts
defer cancel()

message, err := client.Messages.New(ctx, params, option.WithRequestTimeout(20*time.Second))
```